**`enduserAttribution` and `userContentRendererUrl` in Claude Desktop**

`enduserAttribution` (boolean, end-user attribution) and `userContentRendererUrl` (string, the artifact preview iframe origin) were added as MDM keys, for plist or registry deployment, in Claude Desktop v1.24012.0 on 2026-07-21. That release's JSON configuration put both at the top level, next to two top-level strings:

```json
{
  "deploymentDisplayName": "<string>",
  "deploymentDisplaySubtitle": "<string>",
  "enduserAttribution": true,
  "userContentRendererUrl": "<string>"
}
```

Version v1.25927.0 (2026-08-04) renamed the first key to `endUserAttribution`. The earlier spelling stayed accepted and began recording a configuration warning.